Tracking what brokers are doing on the Indonesia Stock Exchange calls for data such as broker accumulation and distribution, broker inventory and a broker summary (bandarmologi). Claude can get these, along with a broker stalker feature and money-flow Sankey diagrams, from a read-only connector in the Claude marketplace. The connector that provides this broker data is Invezgo.